Impersonation of your proxy is the risk when a Claude Enterprise MCP tunnel trusts a certificate authority (CA) that also issues certificates for other purposes. Someone who has one of the tunnel's connect tokens and can obtain a certificate for the tunnel domain from that CA can pose as the proxy. So build a self-signed root CA in your certificate system that serves only the tunnel, make sure that it satisfies every CA certificate requirement, and save its certificate as `ca.crt`. That is the first step of the "Your own server certificate" option.